`computer_toolset_20260801` is one entry in the `tools[]` list that gives the model a whole family of desktop tools, among them `screenshot`, `left_click` and `type`. Identifiers in the Anthropic Python SDK call these individual tools *members*. No desktop driver comes with the SDK. You write one by subclassing `BetaAbstractComputerToolset20260801`, one of the SDK's beta classes, and implementing the tools your backend supports. The backend is whatever reaches your desktop, such as a VNC client, a remote-desktop API or xdotool.

```py
from anthropic.tools.computer import BetaAbstractComputerToolset20260801

class MyDesktop(BetaAbstractComputerToolset20260801):
    def __init__(self, backend, **options):
        super().__init__(**options)
        self.backend = backend
```